**Adding a credential to a vault in the Claude API (beta)**

To store a new credential in a particular vault, put that vault's identifier into the URL path and send a POST request. The identifier fills the `vault_id` path parameter, as in `/v1/vaults/{vault_id}/credentials`. You may also send the `anthropic-workspace-id`, `anthropic-beta` and `anthropic-version` headers, each of which is optional for this call. The operation belongs to the beta vaults endpoints of the Claude API and is named Create a Credential.